An aquarium's feeding-schedule tools sit behind OAuth, and today an employee generates a token by hand each morning and pastes it into the agents' setup. The team wants the agents to get their own access.

For a self-hosted Claude Managed Agents deployment, workload authorization grants do this. A grant is a JSON Web Token (JWT) that the deployment signs and trades for an access token at the aquarium's OAuth authorization server. It is sent under the JWT bearer grant type of RFC 7523, with the `resource` parameter for the MCP server (the tool server that agents call) and the `scope` parameter for the access requested.

The grant's `typ` header follows the Workload Authorization Grant draft specification:

```
typ: oauth-wag+jwt
```

The authorization server checks that value on each request, along with the signature, claims, agent, resource, and scope. A server that can't make every check shouldn't accept grants, with Keycloak the one exception through its dedicated setup.